Limiting what a Claude Code print-mode run spends on API calls, subagents included, is done by giving a dollar amount to `--max-budget-usd`. The run stops when estimated spend reaches that amount, and the flag is not available outside print mode (`-p`):

```bash
claude -p --max-budget-usd 5.00 "query"
```

The number is not an exact ceiling, for two reasons: the comparison uses a cost estimate computed on the client, which may not match the bill, and spend can go past the cap. Set it with headroom below the most you are willing to spend.